**My Zoom App dies with "SyntaxError: redeclaration" as soon as I load the SDK from the CDN. All I did was declare a variable called zoomSdk. What's wrong?**

The variable name is the problem. The Zoom Apps SDK's CDN script defines `window.zoomSdk` globally, so writing `let zoomSdk = ...` redeclares it and causes a SyntaxError in Zoom's browser. The zoom-apps-sdk skill in the Zoom plugin (anthropics/knowledge-work-plugins) calls this global variable conflict the #1 gotcha. It gives two fixes. One is to use a different local name:

```javascript
let sdk = window.zoomSdk
```

The other is to use the NPM import of the SDK, whose package is `@zoom/appssdk`.